Developers deciding how to organize work for AI agents, and weighing what each structure costs against what it delivers, are the audience for a piece Anthropic released on March 5, 2026. It walks through three workflow patterns and gives the benefits and tradeoffs of every one. Filed under the Claude Platform product, the article is titled "Common workflow patterns for AI agents—and when to use them".